**Q: My understanding is that Anthropic's Excel and PowerPoint best-practices webinar says file preparation matters, not just the prompt. Is that right?**

Yes. One of the listed topics in Anthropic's on-demand webinar "Best Practices: Claude for Excel and Claude for PowerPoint" is how to "set your files up for success." The aim of that setup is for Claude to understand a user's templates, slide masters and data structures from the start. According to Anthropic, files prepared this way let Claude generate outputs that fit into the user's existing workflow instead of requiring heavy cleanup afterward. Prompting technique is taught in the same webinar, but as a separate topic from file setup.